Hana writes a family memoir with help from Claude Pro and has allowed her chats to help improve Claude. Her worry is specific: could a detail about her grandmother one day turn up in an answer Claude gives to a stranger?

One of Anthropic's protections addresses what comes out of Claude, as well as what goes in. Anthropic's research in post-training techniques helps minimize the amount of personal data included in Claude's outputs. It applies to consumer users on Claude Free, Pro and Max, and to Claude Code with those accounts, who allow their data to help improve Claude. It works alongside tools that filter or obfuscate sensitive data. The stated aim is to minimize personal data in outputs, and Anthropic still advises care with highly sensitive material such as health records or confidential personal documents.